The `status` skill of the legal-clinic plugin, in Anthropic's anthropics/claude-for-legal repository, treats sending a client status update as a consequential action. Its gate is the supervision workflow under `## Supervision style` in `~/.claude/plugins/config/claude-for-legal/legal-clinic/CLAUDE.md`, reinforced by the Part 0 role check, which confirms that a licensed supervising attorney owns the setup. Two confirmations precede sending: the draft has been reviewed per the supervision protocol (queue, flag or lighter-touch), and all internal review labels, such as `[AI-ASSISTED DRAFT]` and `[VERIFY]`, are gone from the client's copy.